**Choosing how to register a tool in an MCP App view**

How a developer wants to describe tool input decides which registration method an MCP App view (one rendered instance of the app's UI in Claude) uses. If the input should come from a schema library, so that no JSON Schema has to be written, the script calls `app.registerTool`. If the developer prefers to write the JSON Schema directly, the script sets the `onlisttools` and `oncalltool` handlers. Either route registers an app tool, which gives Claude an action in the open app in organizations and conversations that have the feature.